**Helpful arithmetic that costs cache matches**

It seems tidy for an agent loop to report 95,000 tokens left on its second call and 88,200 on its third. Each new number, however, changes the prompt, and every cached prefix holding the earlier number stops being valid. The Claude Messages API already injects its own countdown on the server, so a supported model like Claude Opus 5.6 can self-regulate from a budget fixed at the first request. The pitfall is decrementing `task_budget.remaining` per request under the `task-budgets-2026-03-13` beta; change it only when client code compacts or rewrites the history.